**Thread created by one IAM role, continued by another**

*On Claude Platform on AWS, our intake service opens the message thread and a second service, with its own IAM role, sends later turns. Those turns fail with `thread_not_found`. Is identity the problem?*

That is one of the causes of this error. On Claude Platform on AWS, sign every request of a thread with credentials for the IAM role or IAM user that created it.

Message threads (beta, header `message-threads-2026-08-12`) return that 404 code to a continue request that comes from a different organization or workspace, or from a user or service account other than the thread's creator. A thread created with a workspace key (legacy) stays with that key. To rule these causes out, use one workspace and the same API key, user or service account from the create request onward.